**Active flags and unused rates in QuickBooks Payroll**

A dozen or more pay rates may be attached to a single QuickBooks Payroll employee, the majority with no hours, which makes the first listed rate the wrong basis for a total; the right one is the rate with hours logged against it. Likewise, "active" alone does not show that someone belongs in a run, because a separate employment status may read not-on-payroll or paid leave. Reading both fields and picking the rate in use are cautions from payroll-prep, a skill in Anthropic's small-business plugin.